**Q: I'm picky about my calendar. My understanding is that the call list only proposes slots and I choose which ones get booked. Is that how it works?**

A: That is how it works. For each lead on the list, the `call-list` skill in Anthropic's Small Business plugin offers to block 20 minutes on your calendar for the target date. It shows the proposed entries first, in this form:

```
{time slot} — Call: {Contact Name} ({Company})
```

The skill then tells Claude to wait until you confirm which calls to block before creating any calendar events. You can therefore accept some of the proposed calls and leave out others, and no event is created for a call you haven't confirmed.